**I've uploaded my CSV with the Files API and have its ID. Where does it go when I start a Claude Managed Agents session?**

It goes in the `resources` array of the session creation call, spelled `Resources` in C# and Go. Each entry describes something to mount in the sandbox where the agent works. In Python, with `file` as the object returned by the upload:

```python
session = client.beta.sessions.create(
    agent=agent.id,
    environment_id=environment.id,
    resources=[
        {
            "type": "file",
            "file_id": file.id,
            "mount_path": "/data.csv",
        },
    ],
)
```

The entry sets `type` to `"file"`, names the upload through `file_id`, and optionally gives a `mount_path` that controls its location. Claude Managed Agents is in beta, and Amazon Bedrock sessions receive files without the Files API.